The naming convention at a genealogy research startup is `Family_Tree.Importer`, with capitals, underscores and dots. A developer about to script the company's Claude access wonders whether those labels can be reused unchanged.

They need converting. On Claude Platform, names of Workload Identity Federation (WIF) resources, meaning service accounts, federation issuers and federation rules, must match `^[a-z0-9-]+$`. That permits only lowercase letters, digits and hyphens. A name must be 1 to 255 characters long and unique within the organization for each resource type, so two service accounts cannot share a name.

The label becomes `family-tree-importer`. In the Python SDK, with an `org:admin` OAuth token:

```python
client = anthropic.Anthropic()

service_account = client.organization.service_accounts.create(
    name="family-tree-importer", organization_role="developer"
)
```

Conversion can turn `Tree_Sync` and `tree.sync` into the same string, so the script should check for collisions among resources of one type.